**No SDK in our stack. What should I study to get tool calling right?**

*We talk to Claude over plain HTTP and build every payload ourselves.*

Study the JSON bodies of a Claude Messages API tool loop, one field at a time. A single tool call involves four bodies: two requests and two responses. Calling the API without an SDK is one of two situations where reading them pays off, and the other is debugging what your code sends. In the requests, look at `model`, `max_tokens`, `tools` and `messages`. In the responses, look at `content`, `stop_reason` and `usage`. Then trace how the first response feeds the second request: its `content` becomes an `assistant` message, and the `id` of its `tool_use` block reappears as `tool_use_id` in the result.